**Q: What's the checklist for the Files API when moving self-hosted Claude Managed Agents from 0.20.0 back to an earlier release? I assume the beta header is harmless to leave in our clients.**

That assumption is wrong: the old release can refuse the `self-hosted-files-2026-12-09` beta. Work through these steps in order while 0.20.0 is still running, before you redeploy:

1. Stop handing new work to agents.
2. Let the sessions finish.
3. Download any outputs that you need, since the old release has no way to serve them.
4. Have your clients stop sending `self-hosted-files-2026-12-09`.